Priyanka, who manages volunteers at a community theatre, has just linked a legal service to Claude and has no idea what to type first. Her first attempt brings back a reply from a tool saying that her account has no active plan.

Both problems fall to get-started, one of the skills in the AI Lawyer plugin. Its job is to help a user set up and try AI Lawyer after connecting it. It is meant for four situations: the user has just connected AI Lawyer, asks what it can do, asks how to start, or a tool answers that the account has no active plan.

Priyanka already meets the first and last conditions. Asking "What can AI Lawyer do?" or "How do I start?" would match the other two.